The Seamless plugin for Claude, listed in the claude.com marketplace, names six tools for campaigns and three for campaign steps. The campaign tools are:

- `create_campaign`
- `clone_campaign`
- `delete_campaign`
- `add_contacts_to_campaign`
- `execute_campaign_action`
- `get_campaign_metrics`

For campaign steps, the listed tools are `create_campaign_step`, `delete_campaign_step` and `execute_campaign_step_action`. Campaign management is one of three activities that the listing says Seamless.ai connects for B2B companies, along with prospecting and outreach.